**Which keys to read from a memory tool call**

Looking at or removing a memory file needs only `path` (commands `view` and `delete`). Writing a new file adds `file_text` (`create`). Swapping text uses `path`, `old_str` and `new_str` (`str_replace`), while adding text at a line uses `path`, `insert_line` and `insert_text` (`insert`). Moving a file is the one case without `path`: `rename` takes `old_path` and `new_path`. A Python fragment:

```python
if cmd == "str_replace":
    return self._str_replace(
        tool_input["path"], tool_input["old_str"], tool_input["new_str"]
    )
if cmd == "insert":
    return self._insert(
        tool_input["path"], tool_input["insert_line"], tool_input["insert_text"]
    )
```

These are the input fields of the Claude API's `memory_20250818` tool.